An assistant built on the Claude API may know from the outset that it has a billing tool it will expose only later. That tool is declared up front in the `tools` array, marked as deferred, and shown by reference when the time comes. A plugin tool discovered at turn twenty could not have been listed at the start, so it is added by value in a system message under the `inline-tools-2026-09-15` beta, and it may still be deferred. The setting in both places is `defer_loading: true`, located inside `definition` for the by-value case.